**One behavior across four add-ins**

Moving from a spreadsheet in Claude for Excel to a deck in Claude for PowerPoint, a document in Claude for Word, or an email in Claude for Outlook does not change how Claude's extensions operate. The two features that behave identically in all four add-ins are Connectors, which bring in external context, and Skills, which are reusable task recipes. You turn them on in your Claude settings, provided you are signed in with your Claude account directly rather than through a third-party platform.